**Detecting destructive shell commands in a Claude Code mod**

Recursive deletes with `rm -r` or `rm -rf`, a `git reset --hard`, and a `git push` carrying `--force` are commands a mod may want the user to approve first. One regular expression tested against `e.command` in a `tool.call` hook for Bash and Monitor catches all four. Its coverage is incomplete, since a short form like `git push -f` doesn't match. Stored as a constant named `RISKY`, it lets other commands pass without a question:

```javascript
const RISKY = /\brm\s+-rf?\b|\bgit\s+reset\s+--hard\b|\bgit\s+push\b.*--force/
// inside the hook:
if (!RISKY.test(e.command ?? '')) return next(e)
```